# Design Note: Keeping the MCP Registry's Formats Stable and Aligned

**Context.** The Registry Working Group (WG) of the Model Context Protocol (MCP) project owns two specifications that other software builds against. One is the `server.json` schema, which describes an MCP server's identity, packages, runtime configuration and capabilities. The other is the Registry API specification, an OpenAPI spec for how a registry exposes server metadata. The group's charter gives each one a success criterion.

**Goal for the schema.** `server.json` and the Server Card format should line up, with no unintentional divergence between them. Server Card belongs to a different group, the Server Card WG, so the Registry WG cannot settle this alone. The link matters because the registry will expose Server Cards plus local package-related metadata for published entries.

**Goal for the API.** Version 1 of the Registry API specification should be both finalized and stable. This is an aim and not a report of completion: the work item "Registry API v1 GA" has the status Ideating.

**How changes are approved.** Technical design within scope is decided by WG consensus. Additive spec changes need WG consensus followed by Core Maintainer approval, and breaking or fundamental changes need wider review on top of that. Prioritizing proposals inside the group rests with the WG Leads.

**Who is involved.** The leadership changed on 2026-07-30, when Tadas Antanavicius (@tadasant) stepped down as Lead and Radoslav Dimitrov (@rdimitrov) became the sole Lead. Antanavicius stayed on as a WG Member, and the charter names @tadasant as champion of the "Server Card / `server.json` alignment" work item, which is In Progress with a Q2 2026 target.